**I only configured a resource on `FoundryBackend`. Does `baseUrl()` give me anything?**

*I never set a base URL, so I expect the getter to have nothing to return. Should I assemble the URL from the resource name myself?*

There's no need. In the Claude API Java SDK release for API version `2026-10-21`, `FoundryBackend.baseUrl()` returns the URL that requests are actually sent to. It comes from one of two places: the base URL you set, or, as in your setup, the URL built from the resource.

In both cases the returned URL ends in `/anthropic`, so keep that in mind if you compare it with another string or append a path. This method is also the replacement for `getBaseUrl()` on `FoundryBackend`, which the same release removes.